While reviewing a pull request at a 3D-printing service, a developer deletes one line from a Google Cloud allow list. It ends in `gs-project-accounts.iam.gserviceaccount.com`, doesn't mention Anthropic, and looks like a stray paste.

That line belongs there. The list supports customer-owned storage for Enterprise Frontier Safeguards (EFS, beta), where Sealed Safety Data lives in a bucket in your own account. When domain-restricted sharing is on, restricting IAM grants to organization members, eight accounts must be allowed: seven from Anthropic, plus your project's own Cloud Storage service agent. That agent is the one that uses the bucket's key. In a policy it is written as:

```
serviceAccount:service-123456789012@gs-project-accounts.iam.gserviceaccount.com
```

Swap `123456789012` for your project's number. Restore the entry before applying the setup file, and allow up to 15 minutes for the policy change.